**Telling credential failures apart in an automated job**

Rohan's nightly job runs Claude Code with `-p`, its non-interactive mode, to summarize the day's merged changes. His script searches error text with a regular expression to guess whether the cloud sign-in broke.

A structured error code does this job. In non-interactive mode with `-p`, and in the Agent SDK, a failure to load AWS or Google Cloud credentials carries the code `cloud_credential_error`. It means Claude Code couldn't get usable credentials from the AWS credential provider chain or from Google application default credentials, so no request reached the provider. Rohan can branch on that code and alert whoever renews the sign-in.

The version matters. Before Claude Code v2.1.267, the structured code for this failure was `server_error` or `unknown`, and the message showed only the detail text after `API Error:`. A check for `cloud_credential_error` won't match on those versions.